On-call staff at a parking-reservation company already watch one observability platform for every service. Now that a Claude-based dispute assistant has launched, they refuse to keep a second dashboard open, and the developer expects to write custom parsing to avoid that.

Claude's OpenTelemetry tracing is meant to be viewed in the platform that a team already has. OpenTelemetry is a vendor-neutral standard, and most observability platforms support it. The Claude API and the Anthropic SDK also use attributes from the GenAI semantic conventions on their spans, a span being one step such as a model request or a tool use. A platform that supports those conventions can recognize the spans without extra setup. The developer's first check, then, is whether the company's platform supports OpenTelemetry and the GenAI semantic conventions.